The first text block of the response is where the JSON sits after a Claude Java SDK request that uses structured outputs (schema-conforming responses) with a raw JSON schema. Reaching it takes one stream pipeline, and the resulting string is readable as a Jackson `JsonNode`:

```java
String json = client.messages().create(createParams).content().stream()
    .flatMap(contentBlock -> contentBlock.text().stream())
    .findFirst().orElseThrow().text();
IO.println(new ObjectMapper().readTree(json));
```

Developers whose schema goes beyond a flat object, with nesting, arrays and descriptions, can study a longer program in the `anthropics/anthropic-sdk-java` repository named `StructuredOutputsRawExample.java`.